After an administrator revokes a permission for the whole tenant, one person may find that Claude still has that access through the Microsoft 365 connector. This happens when the permission was granted to that user individually, because tenant-wide changes skip such grants. Clearing them requires Microsoft Graph or PowerShell. To find them for work or school accounts, look in Microsoft Entra at the app's User consent tab.